**Test production deployment of a support prompt**

A test production setting is where Anthropic's customer support agent guide recommends putting a Claude support prompt once it is drafted, together with running evaluations. The reason given is practical: how well a prompt works is hard to know without those two steps. The deployment is a small application with three ingredients. The prompt shapes the assistant, the Anthropic SDK makes the API calls, and Streamlit, a Python framework, provides the user interface.